**Giving a mod's pane the whole terminal in Claude Code**

A Claude Code mod's pane normally shares the screen, as a sidebar beside the transcript or a framed region above the prompt. In fullscreen rendering, which `/tui fullscreen` turns on, a mod can request the entire terminal together with keyboard focus. The request has to follow something the user did, namely a command, a prompt, or a button press, and it needs v2.1.334 or a newer release. The mod makes it by passing the value `'full'` in the `placement` field of `$.ui.open`:

```javascript
await $.ui.open({ id: 'hello-tabs', title: 'Hello tabs', placement: 'full' })
```